**CLAUDE.md should stay concise**

CLAUDE.md is the file that gives Claude Code persistent, project-specific context. Anthropic's guide to the file acknowledges the temptation to make it comprehensive right away and tells readers to resist that urge. The reason is that CLAUDE.md is added to Claude Code's context every time, so from a context engineering and prompt engineering standpoint it should be concise. As one option, the guide suggests splitting information into separate markdown files and referencing them inside CLAUDE.md.